An invoice-processing pipeline in .NET passes Claude's reply through several later steps. The team wants an oddly shaped reply to be caught immediately on arrival, and has begun touching each field by hand to test it.

The Anthropic C# SDK has response validation for this purpose. By default, a mismatched type raises `AnthropicInvalidDataException` only when the property is accessed. Three options check upfront that a Claude API response is completely well-typed.

Call `Validate()` on one response:

```csharp
var message = await client.Messages.Create(parameters);
message.Validate();
```

Enable `ResponseValidation` for the whole client:

```csharp
AnthropicClient client = new() { ResponseValidation = true };
```

Or enable it for a single call through `WithOptions`:

```csharp
var message = await client
    .WithOptions(options =>
        options with { ResponseValidation = true }
    )
    .Messages.Create(parameters);
```

For a pipeline where every reply matters, the client-wide setting replaces the manual field checks.